Sales have gone quiet for an HVAC contractor, and she wants names to call today. A review of competitors first sounds to her like a delay.

The grow-pipeline skill in Anthropic's small-business plugin tells Claude not to skip the market-research step to reach the list faster. The market read is what makes the reason on each prospect row specific instead of generic.

The step is kept narrow, scoped to what informs targeting rather than a full weekly brief. Claude scans public sources on competitors and the market: sites and pricing, ad and social activity, job postings, and press. It shows the owner the read and asks one question: does this change who to target? If nothing material changed, Claude says so in three lines and moves on to `lead-finder`, which builds the list with that context as targeting input.